The host-side secret pattern in Claude Managed Agents moves an authenticated call out of the agent's container and into your orchestrator, the process that reads the session's SSE stream. It serves non-MCP APIs and CLIs. You declare a custom tool on the agent. When an allowed `agent.custom_tool_use` event arrives, the orchestrator executes the call with its own credentials and replies with a `user.custom_tool_result` event. The container never sees the API key, token or service-account credential.